# The delegate interface in the Zoom Video SDK for Linux

The partner-built Zoom plugin in Anthropic's `anthropics/knowledge-work-plugins` repository is a Claude plugin for planning, building and debugging Zoom integrations. It includes an API reference for the Zoom Video SDK on Linux. According to that reference, session events reach a C++ application through `IZoomVideoSDKDelegate`, a callback interface whose methods are all pure virtual `void` functions, declared with `= 0`. The main SDK object, `IZoomVideoSDK`, registers and removes delegates:

```cpp
virtual void addListener(IZoomVideoSDKDelegate* listener) = 0;
virtual void removeListener(IZoomVideoSDKDelegate* listener) = 0;
```

Five callbacks concern the session itself. `onSessionJoin()` and `onSessionLeave()` take no arguments. `onError(ZoomVideoSDKErrors errorCode, int detailErrorCode)` carries an SDK error value and an integer detail code. `onSessionNeedPassword` and `onSessionPasswordWrong` each receive an `IZoomVideoSDKPasswordHandler* handler`.

Another five concern users, and their arguments vary. `onUserJoin` and `onUserLeave` get an `IZoomVideoSDKUserHelper*`, the user management helper, together with a list of type `IVideoSDKVector<IZoomVideoSDKUser*>*`, where `IVideoSDKVector` is the SDK's vector collection. `onUserHostChanged` pairs the same helper with one `IZoomVideoSDKUser*`. `onUserManagerChanged` and `onUserNameChanged` receive the user pointer and nothing else.

The media status callbacks repeat the helper-plus-list pattern. `onUserVideoStatusChanged` supplies an `IZoomVideoSDKVideoHelper*` and a user list, while `onUserAudioStatusChanged` and `onUserActiveAudioChanged` supply an `IZoomVideoSDKAudioHelper*` and a user list. Sharing departs from that pattern by naming a single user and a share action:

```cpp
virtual void onUserShareStatusChanged(IZoomVideoSDKShareHelper* pShareHelper,
                                     IZoomVideoSDKUser* pUser,
                                     IZoomVideoSDKShareAction* pShareAction) = 0;
```